**The `system/init` event in Claude Code**

`system/init` is the event that describes a session when Claude Code runs non-interactively with `claude -p` and writes `stream-json` output, a format in which each line is a JSON object for one event. It reports session metadata, including the model, the tools, the MCP servers, and the plugins that loaded. Normally `system/init` opens the stream. The exception is a run that produces startup events, which are emitted ahead of it.

```bash
claude -p "Explain recursion" --output-format stream-json --verbose --include-partial-messages
```